**`forceLoginOrgUUID` with several organizations**

`forceLoginOrgUUID` is a Claude Desktop policy key, available to administrators on Team or Enterprise plans, that requires a login to belong to a listed organization. To accept more than one organization, set it to a JSON array of organization UUIDs and save that array as a single string value:

```
["<uuid-1>","<uuid-2>"]
```

With an array, any listed organization is accepted and none is pre-selected at login. An account that belongs to none of them can't log in.